**After pointing a Claude Sonnet 5.5 agent at `claude-opus-5-6`, I left the thinking config alone since I assumed thinking types are portable across models. Requests fail. Why?**

Check whether the config uses the `between_tools` thinking type. Claude Opus 5.6 rejects it. On Claude Opus 5.6, leave `thinking` out of the Messages API request or set its type to `"adaptive"`.

While you are in there, account for three more differences from Claude Sonnet 5.5. Claude Opus 5.6 has a data retention requirement, and not meeting it can also return a 400 error. Its default effort is lower. Its input and output prices are both higher. Other changes exist too, so finish with the Claude Sonnet 5.5 migration checklist.